**We manage Claude Desktop on 3P through the Enterprise Admin Console. Where do I switch on security scanning for skills, and can one team have a different setting?**

To turn on skill scanning for Claude Desktop on third-party (3P) in the Enterprise Admin Console:

1. In **Organization settings**, open the **Capabilities** page under **Desktop 3P**.
2. Under **General restrictions**, turn on the **Skill and plugin security scanning** switch.
3. Click **Save changes**.

A team can differ, because a group's permission policy has the same switch, and its setting overrides the organization's setting for that group. Users don't need to relaunch, since changes take effect at the app's next configuration check. With scanning on, the app refuses skills and uploaded plugins outside its size and file type limits and changes some characters in those it accepts, which can break them.